# Upgrade checklist: changed behavior in Claude Desktop v2.110.0 for 3P administrators

Claude Desktop v2.110.0 (2026-09-15) changed four behaviors in third-party (3P) deployments that take effect without a new key being set. Check each one against your environment.

- [ ] **Log collection on macOS.** Native log files, including those of the Cowork workspace, moved from `~/Library/Logs/Claude` to `~/Library/Logs/Claude-3p`, where the rest of the deployment's logs are kept. Update any support instructions that name the old folder.

- [ ] **Approval prompts in Chat.** Chat stopped asking when Claude hands back a file that it produced. Where `chatAdvancedFileAnalysisEnabled` (advanced file analysis) is on, it also stopped asking at each step of analyzing an attached file. This matched Cowork, and connector actions kept their prompts. If you want the per-step prompt in Chat and Cowork, add `"Bash": "ask"` to `builtinToolPolicy`.

- [ ] **Reach of MCP tool permissions.** Entries in `managedMcpServers` and `orgPluginSettings` began to apply to MCP servers from any installed plugin, including ones that run locally. Permission rules also began to cover tools whose names contain characters such as dots or spaces. Review your entries with this wider reach in mind.

- [ ] **SSH in Code sessions on macOS and Linux.** Connections switched by default to the OpenSSH `ssh` program on the device. The organization's own SSH setup, such as Kerberos sign-in and `ssh_config` options, therefore applies to them. To stay on the app's built-in SSH library, set `sshTransport`, a beta setting, to `builtin`.